# One session, start to finish: a Zoom Video SDK for Web timeline

This timeline traces a browser session as the web reference in the partner-built Zoom plugin (anthropics/knowledge-work-plugins) describes it.

**Server setup.** For optimal performance with SharedArrayBuffer, the reference recommends that the server send two headers:

```
Cross-Origin-Opener-Policy: same-origin
Cross-Origin-Embedder-Policy: require-corp
```

As of SDK v1.11.2, SharedArrayBuffer is elective, meaning it is not strictly required.

**Joining.** The plugin's example puts the join call inside try/catch and decides how to recover by looking at `error.reason`. A reason containing 'signature' means regenerating the signature and retrying. One containing 'Session' means showing "Waiting for host..." and polling. One containing 'Permission' means guiding the user to enable permissions.

```javascript
try {
  await client.join(topic, signature, userName, password);
} catch (error) {
  if (error.reason?.includes('signature')) {
    // Regenerate signature and retry
  } else if (error.reason?.includes('Session')) {
    // Show "Waiting for host..." and poll
  } else if (error.reason?.includes('Permission')) {
    // Guide user to enable permissions
  }
  console.error('Join failed:', error);
}
```

**In the call.** After joining, the app gets the media stream with `client.getMediaStream()`, which only works once `join()` has completed. That object controls the user's own video and audio, and each call is awaited:

```javascript
await stream.startVideo();
await stream.startAudio();
await stream.muteAudio();
await stream.unmuteAudio();
await stream.stopVideo();
```

**Exit.** Calling `await client.leave()` removes the caller from the session while everyone else stays. Calling `await client.leave(true)` ends the session for all participants, and that form is reserved for the host.